When Tom first connected his Apple silicon Mac to Claude Science with remote control, he declined the question about the graphics chip. Now he needs MLX, but reconnecting never shows the question again.

Setup asks about the GPU only once. To change the answer in either direction, he removes a state file:

1. Press Ctrl+C in the terminal where the Mac was connected.
2. Open a new terminal window and run:

```bash
rm ~/.claude/state/only-plugins/state/claude-science-mac-gpu.json
```

3. Connect again from that window and answer the GPU question. If setup asks to restart Claude Science, answer yes; a restart stops any running code.
4. In a new chat, ask Claude to check whether its code can use the GPU.

Saying yes lets code get out of the sandbox and do anything Tom can on that Mac. The GPU can't be turned on if his admin requires a sandbox for Claude Code.